An owner on a Claude Team or Enterprise plan who is staging a plugin, or deprecating one, can keep it out of members' sight by setting it to "Not available" in the organization's plugin marketplace. If the goal is instead to offer a plugin that members find on the **Discover** tab and add for themselves, the matching preference is "Available to install."